Before a single task is handled, an agent wired to Slack, GitHub, Splunk, Grafana and Sentry can have roughly 55k tokens of its context filled by tool definitions. A given request needs only 3–5 of those tools. Loading that handful in place of the full set typically removes more than 85 percent of the overhead. For Claude 4.5 and later models on the Claude API, the tool search tool provides this on-demand loading.